"How to evaluate new models: four best practices from six teams" is an Anthropic article about what evals, the tests a team runs to judge a model, look like in practice. It examined Optiver, Rogo, Deloitte, Walleye Capital, Factory, and Box, describing the group as a trading firm, a hedge fund, a consultancy, and three software companies. For each, it looked at how the team tests new models against the work it actually does.